**A caching check that always reports zero**

An automated check for a bike-repair chatbot sends a two-question conversation twice and asserts that the second call reused cached input. It fails on every run, although the Python request to the Claude Messages API includes `cache_control={"type": "ephemeral"}` and appends its new instruction as a `"role": "system"` message rather than editing the top-level `system` field.

The setup is correct and the fixture is too small. Prompt caching applies only when the conversation meets the minimum cacheable prompt length. Below that length, `cache_creation_input_tokens` and `cache_read_input_tokens` both stay at 0, even with `cache_control` set, and they remain there until the conversation grows.

The fix belongs in the test. Use a realistic repair session long enough to pass the minimum, send it once so the prefix is cached, then append the system message and check `cache_read_input_tokens` on the following request.